**Q: If my Claude Code sessions behind the self-hosted Agent Proxy only have proxy-bound tokens, how do their model calls get authenticated at all?**

The self-hosted Agent Proxy supplies the credentials. For a runner that registers through it, the proxy holds what are called the Anthropic tokens: the runner and session tokens that the Anthropic API accepts directly. It keeps those tokens in memory and adds them to requests for some API routes, and model calls are among those routes. The runner and its sessions, meanwhile, carry tokens that work only through an Agent Proxy for their environment. Note that the proxy attaches Anthropic tokens to some routes rather than all of them, and some tokens on the runner still work without the proxy.